Temper, Datadog's kernel for agentic systems, takes specifications from agents instead of application code. The kernel reads each specification, verifies it through four layers of analysis and deploys the running system that the specification describes. A July 21, 2026 claude.com article states that there is no drift between what was verified and what is running, because the specification is both the artifact that gets proved and the artifact that gets executed.